A message thread on the Claude API lets each call after a conversation's first send only its new messages, and it is requested through the `thread` field. That field does not have to appear in application code for threading to be active, because an SDK helper or tool runner can add `thread` on its own. To learn whether a conversation is already threaded, a developer inspects a request as it was actually sent. Reading the calling code alone can miss it.